**I restricted network access, yet Claude still searches the web and uses Chrome in Cowork. How do I shut those off?**

Each has to be turned off separately. On Claude Team and Enterprise plans where Chat and Cowork are separate options, network egress permissions (the outbound access settings under **Code execution**) don't govern web search or Claude in Chrome, the feature that lets Claude open websites in a member's own Chrome browser. An owner can disable them here:

- **Web search:** **Organization settings > Capabilities**.
- **Claude in Chrome:** **Organization settings**.

Egress permissions also leave web fetch, artifacts, and other MCPs untouched, so account for those when you judge what Cowork can still reach.